The audit-support skill in Anthropic's finance plugin lists five key attributes to test for a manual control, which is a control performed by people using judgment. Was it performed by the right person, with proper authority? Was it performed timely, within the required timeframe? Is there evidence of the review, such as a signature, initials, an email or a system log? Did the reviewer have sufficient information to perform an effective review? Were exceptions identified and appropriately addressed?